**`gcloud auth application-default print-access-token` with List Review Notices**

The command `gcloud auth application-default print-access-token` supplies the access token for a List Review Notices request on Google Cloud (Anthropic managed). List Review Notices is the beta endpoint (`GET /v1/compliance/review/notices`) that returns Anthropic's compliance review notices. Shell command substitution places the printed token in the `Authorization` header:

```bash
-H "Authorization: Bearer $(gcloud auth application-default print-access-token)"
```

The `api.anthropic.com` version of the call has the same header shape but puts `$ANTHROPIC_API_KEY` after `Bearer`.